**Two requests that verify a lazy-auth custom connector**

Two messages in a Claude conversation show whether a custom connector defers sign-in correctly, the behavior called lazy authentication. A public request, such as listing products, is answered with no sign-in prompt. A protected request, such as asking for one's own orders, pauses for authentication, and the original tool call finishes once the person has signed in. Unless the organization has Enterprise Managed Auth configured for that connector, in which case a token exchange happens silently, the prompt that appears at this pause is the inline **Connect** card.